**Looking up, editing and listing an organization's users in TypeScript**

Fetching the users of an organization means a GET on `/v1/organizations/users`, which yields a `BetaOrganizationUsersPage`. Working with one person means adding the user ID to the path: GET `/v1/organizations/users/{user_id}` reads the record and POST on it makes a change, with a `BetaOrganizationUser` as the result in either case. The Anthropic TypeScript SDK wraps these three requests as the beta methods `list`, `retrieve` and `update` of `client.beta.organization.users`.

```ts
// GET /v1/organizations/users
client.beta.organization.users.list({ ...params })
// GET /v1/organizations/users/{user_id}
client.beta.organization.users.retrieve(userID)
// POST /v1/organizations/users/{user_id}
client.beta.organization.users.update(userID, { ...params })
```